"Dense is better than verbose" is the rule of thumb for writing a CLAUDE.md file, the document that tells Claude Code about a project. The file should stay short enough and clear enough for a person to read, so concise and human-readable text is the goal. This advice is one of five tips that Claude is told to share when presenting recommendations under claude-md-improver, a skill in the CLAUDE.md Management plugin of Anthropic's claude-plugins-official repository.